**Choosing columns for a sessions table**

Lena is designing a database table for usage reporting at a holding company. She needs a key for each row and a way to group rows by subsidiary and by workspace.

Every session that the Claude Compliance API returns from `GET /v1/compliance/apps/sessions/local` supplies these values:

```json
{
  "type": "compliance_local_session",
  "id": "clls_eyJ2IjoxLCJvIjoiOWEx…",
  "organization_uuid": "9a1e0000-0000-0000-0000-000000000000",
  "workspace_id": "wrkspc_01SvYKoWVRVHoEbwESNvzYdR"
}
```

The `id`, prefixed `clls_`, is unique within the parent organization, so it works as Lena's key there. She should store it as an opaque string and extract nothing from it, because its format may change without notice. The `organization_uuid` field identifies the child organization that the session belongs to. The `workspace_id` field, prefixed `wrkspc_`, is null for sessions not attributed to a workspace, so that column must allow nulls.